With an API key in `$ANTHROPIC_API_KEY` and a session ID in `$SESSION_ID`, one shell command fetches the resources of a Managed Agents session from the Claude API:

```bash
curl https://api.anthropic.com/v1/sessions/$SESSION_ID/resources \
    -H 'anthropic-version: 2026-10-21' \
    -H 'anthropic-beta: managed-agents-2026-04-01' \
    -H "Authorization: Bearer $ANTHROPIC_API_KEY"
```

The key is sent after the word `Bearer`, the version header carries `2026-10-21`, and the beta header carries `managed-agents-2026-04-01`. The endpoint being called is the beta List Session Resources.